A 7-point olympiad problem that collapses to a one-liner has probably been misread. The test question for choosing among interpretations is "under which reading is this a real problem?", and the harder reading is the one to solve, with the easy one mentioned as no more than a remark. This procedure is how the math-olympiad plugin in anthropics/claude-plugins-official, through its verifier_patterns.md file, says to run Pattern 60, "Easiest-interpretation trap".